**Q: Any ready-made MCP configs in plugin-dev that I can copy from?**

Yes. The plugin-dev plugin's mcp-integration skill lists three working example configurations in its `examples/` directory, each showing a different way for a Claude Code plugin to connect to a Model Context Protocol (MCP) server. `stdio-server.json` configures a local stdio MCP server. `sse-server.json` configures a hosted SSE (Server-Sent Events) server with OAuth. `http-server.json` configures a REST API with token auth. The skill describes four server types in all, and the fourth, ws (WebSocket), has no file in that list of examples.